**Changing the operator service account: effect on billing**

The operator service account of a Linked billing app (Claude Platform OAuth, beta) is the non-human account that bills the app's linked customers. Changing it splits Claude API requests into two groups. Requests made as the earlier service account, or with a customer's access token that the back end already holds, stop billing customers shortly after the change. Requests made as the new operator service account can still bill linked customers. The exception is when operator-only authentication was turned off, because then only customers' own access tokens can bill.